**Questions and answers: domains and webhooks in the Linkly connector for Claude**

*Does the connector handle more than short links and click counts?*
Yes. Linkly is a link-management and analytics platform, and its Claude marketplace listing says that connecting it to Claude also lets a user manage custom domains and configure click webhooks. These sit beside creating branded short links, looking up and searching links, and reading click analytics.

*Which tools cover custom domains?*
There are four. They are `list_domains`, `create_domain`, `delete_domain` and `update_domain_favicon`. A favicon is the small icon that a browser shows for a site, and the favicon tool is the only domain tool with `update` in its name.

*Which tools cover webhooks?*
A webhook is an automated notification sent from one service to another when an event occurs, and Linkly's listing calls these click webhooks. Six tools belong here, in two sets of three. One set is `subscribe_webhook`, `unsubscribe_webhook` and `list_webhooks`. The other set adds `link` to each name: `subscribe_link_webhook`, `unsubscribe_link_webhook` and `list_link_webhooks`.

*How do the two groups differ in their verbs?*
Both groups offer a list operation. Domain tools otherwise use create, delete and update, while webhook tools use subscribe and unsubscribe.

*Where do these changes take effect?*
Domain management and webhook configuration, like the connector's link and analytics work, take place within the user's authenticated Linkly workspace.